**Q: Can I trim cost on a Claude advisor setup by lowering the executor's effort and letting it decide when to call for help?**

Be careful with both ideas. In the advisor pattern, a cheaper executor model runs the loop and consults a frontier Claude model on hard decisions. It pays only when the capability gap between the two is wide and the executor actually consults.

The consult rate is the fragile variable. Lowering effort can take a pairing from consulting on most tasks to almost none, and then it scores below the executor running alone. Gating the consult well needs a cheap signal. Asking the executor to spot hard cases itself demands the very judgment it is missing. Track the consult rate whenever effort changes.